Out of REST habit, a developer at a note-taking company has her server answer `201` when a file is saved and `202` when it is waiting for one. Claude sometimes treats a successful save as a failure, or seems to ignore the answer.

Her product is a Claude connector, added from the Connectors Directory, whose MCP server handles files through the experimental File Uploads and Downloads extension (`io.modelcontextprotocol/files`). An MCP server that supports these transfers should send each result with HTTP status `200`. Under another status, Claude might read the result as an error, or might not read it at all.

The kind of result is stated in its body: `"resultType": "input_required"` asks Claude to send a file, and `"resultType": "complete"` ends the call, with `"isError": true` if the tool failed. She changes the server so that all of these results go out with status `200`.